Spend on the Claude API clusters in a few difficult tasks. One research run of 20 problems put 43% of its cost into just two of them, and this concentration appears even without failures. When a cheap model does fail, those failed tasks determine what the workload costs. An evaluation built on average cases hides both effects, because models perform alike there and the lowest price seems to win. The corrective is to compare models on the hardest tenth of the work, summarized as pricing the tail, not the median.